**Q: How do I tell whether an agent can launch helpers, and whether it can make up new ones or only use saved ones?**

Look at `subagents` inside a `multiagent_20261001` configuration, found in the `multiagent` field of a Managed Agents agent. It decides whether the agent can spawn session threads; `type: "disabled"` means it cannot. When enabled, it has two more fields. `inline_agents` is enabled or disabled and says whether the agent can define inline agents, which are not saved, as it spawns threads. `predefined_agents` lists saved agents it can spawn, each resolved to a specific `version`.

```json
{
  "subagents": {
    "type": "enabled",
    "inline_agents": {"type": "disabled"},
    "predefined_agents": [{"type": "agent", "id": "...", "version": 1}]
  }
}
```

The Claude API returns this from `POST /v1/agents`, a beta endpoint requiring `anthropic-beta: managed-agents-2026-04-01`.